Priya, a data engineer, wants a plugin from a colleague's forked catalog. She adds `--marketplace <source>` to Claude Code's plugin install command, pointing at the fork, and nothing gets installed. Instead she sees:

```text
Marketplace "acme-tools" is already added from a different source (github:acme/plugins). To use this source instead, remove that marketplace first with /plugin marketplace remove acme-tools.
```

The cause is a name collision. A marketplace is a catalog of plugins, and Claude Code fetched the catalog from the source she named. That catalog is called `acme-tools`, the same name as a marketplace she had already added from `github:acme/plugins`. Claude Code keeps the existing marketplace and does not replace it, so the plugin isn't installed. The error appears whether she runs the install inside a session or from her shell. Her original `acme-tools` marketplace is still in place afterward.